**Q: My coworker and I both use Claude Code on Windows with Git Bash. Claude runs PowerShell for her but not for me. I go through Amazon Bedrock. Is that why?**

Most likely, yes. On Windows with Git Bash installed, Claude Code's PowerShell tool, which lets Claude run PowerShell commands natively, is on by default for claude.ai and Console accounts. In Amazon Bedrock, Google Cloud's Agent Platform, and Microsoft Foundry sessions you enable it yourself:

```
CLAUDE_CODE_USE_POWERSHELL_TOOL=1
```

The variable also works in the other direction. If your coworker signs in with a claude.ai or Console account and doesn't want the tool, she can set `CLAUDE_CODE_USE_POWERSHELL_TOOL` to `0` to turn it off.